**`@JsonProperty` and `@JsonIgnore` on tool members**

`@JsonProperty` brings a non-`public` field or getter method into the JSON schema that the Anthropic Java SDK generates for a tool's parameters. `@JsonIgnore` works the other way round: it removes a `public` field or getter method from that schema. Both apply to tool classes registered through `addTool()` on the beta `MessageCreateParams` builder.

```java
static class SearchCatalog {

    @JsonProperty
    private String query;      // non-public, included in the schema

    @JsonIgnore
    public int callCount;      // public, excluded from the schema
}
```

In this class `query` is a tool parameter and `callCount` is not.